# How to build and push the Claude apps gateway image to Amazon ECR

These steps follow Anthropic's example deployment of Claude apps gateway (a sign-in gateway between Claude Code and a model upstream) on AWS. It is a working example to adapt, not a supported production deployment.

**1. Assemble the build context.** Put the `linux-x64` glibc binary at `./claude`. For ECS, include your filled-in `gateway.yaml`: the example bundle's Dockerfile copies it to `/etc/claude/gateway.yaml`, and a Dockerfile you write must copy it to that same path. The three secrets arrive separately, as environment variables injected by the task definition.

**2. Fetch the RDS certificate bundle.** It is the trust anchor for `sslmode=verify-full` in the Postgres connection string. AWS rotates it, so download it for every build.

```bash
curl -fL --proto '=https' -o rds-global-bundle.pem \
  https://truststore.pki.rds.amazonaws.com/global/global-bundle.pem
```

A custom Dockerfile needs two lines to copy and trust it:

```dockerfile
COPY rds-global-bundle.pem /etc/claude/rds-global-bundle.pem
ENV NODE_EXTRA_CA_CERTS=/etc/claude/rds-global-bundle.pem
```

**3. Create the repository and sign in.** With immutable tags, the `<version>` tag you pin at deploy time cannot later be silently re-pointed at another image.

```bash
aws ecr create-repository --repository-name claude-gateway \
  --image-tag-mutability IMMUTABLE \
  --image-scanning-configuration scanOnPush=true
aws ecr get-login-password --region "$AWS_REGION" \
 | docker login --username AWS --password-stdin \
    "${ACCOUNT_ID}.dkr.ecr.${AWS_REGION}.amazonaws.com"
```

**4. Build and push.** The example task definition runs `linux/amd64`, and the build platform must match it.

```bash
docker build --platform=linux/amd64 \
  -t "${ACCOUNT_ID}.dkr.ecr.${AWS_REGION}.amazonaws.com/claude-gateway:<version>" .
docker push "${ACCOUNT_ID}.dkr.ecr.${AWS_REGION}.amazonaws.com/claude-gateway:<version>"
```

To run Fargate on ARM64 (Graviton), use the `linux-arm64` binary, build `linux/arm64`, and set `cpuArchitecture` to `ARM64`.